**Q: I figure the Explanatory Output Style plugin for Claude Code only changes formatting, so it shouldn't affect my token usage at all. Right?**

No, it does use tokens. The plugin's README, in Anthropic's `anthropics/claude-plugins-official` repository, carries this notice near the top: "WARNING: Do not install this plugin unless you are fine with incurring the token cost of this plugin's additional instructions and output."

That warning names two costs. The first is the additional instructions, which the plugin injects into every session through a SessionStart hook. The second is the additional output, because those instructions ask Claude to write brief educational explanations before and after writing code. Anyone who does not accept both costs is told not to install it.